**Certificate expiry date: what to alert on for each MCP tunnel host**

The certificate expiry date of every Docker Compose host deserves an alert when a Claude Enterprise MCP tunnel runs on several hosts. If setup issued the server certificate, renewal happens on the first host alone, about every 60 days. Added hosts hold copies, and you have to bring each new certificate to them. Requests fail once a copy has expired.